**Listing approved SSH hosts and quieting warnings in Claude Desktop**

Priya manages laptops for an engineering group. She wants an approved list of remote servers in Claude Desktop's settings, and she wants to stop notices about outdated settings from reaching staff.

Claude Desktop v1.40609.0 (2026-08-27) added a managed configuration key for each need. `sshHostAllowlist` is the SSH host allowlist, a `string[]` that was marked Beta. `disableConfigDeprecationWarnings` is a `boolean` that hides configuration deprecation warnings. Priya uses those names as MDM keys in a plist or registry deployment. For a local file or a bootstrap remote configuration, the JSON shape is:

```json
{
  "codeSurface": {
    "sshHostAllowlist": ["<string>"]
  },
  "appearance": {
    "disableConfigDeprecationWarnings": true
  }
}
```

The follow-up release, v1.40609.1 (2026-08-30), had no configuration changes, so the same settings cover both versions.